# Review notes on a Claude for Word rollout plan

An admin at a company on an Enterprise plan drafted a plan for deploying Claude for Word, the add-in that brings Claude into Microsoft Word. The reviewer's notes follow each line of the draft.

**Draft: "Confirm that we qualify."**
The company qualifies. Claude for Word is generally available on Enterprise, as well as on Pro, Max, and Team plans.

**Draft: "Go straight to Integrated apps."**
A step is missing. Standard deployment through the Microsoft 365 Admin Center (admin.microsoft.com) begins at Settings, Org Settings, User owned apps and services, where "Let users access the Office Store" is turned on. After that, open Settings, Integrated apps, Add-ins.

**Draft: "Search for Claude for Word."**
Correct the search term. The name to look for in Microsoft AppSource is "Claude for Microsoft 365".

**Draft: "It has to go to everyone at once."**
It does not. The admin can assign the add-in to the whole organization or to specific users or groups.

**Draft: "Tell users that setup is finished."**
Users still have two things to do: activate the Claude add-in and sign in. Give the path for each platform, since Mac users activate it from Tools, Add-ins, while Windows users go to Home, Add-ins.

**Draft: "No reported issues for the help desk."**
Add one item for Windows. After the Microsoft 365 updates of September and October 2026, some Windows users found their chat history and uploaded skills missing from the Claude add-in. Anthropic reported that it was working with Microsoft on a solution.